A release manager notices that automatic snapshot commits from some machines are signed and others aren't, and that one old machine fails to commit at all. The commits come from lifecycle hooks, the `checkout` and `post-session` scripts of Claude Code self-hosted runners (public beta on Team and Enterprise plans).

On v2.1.280 or later, the runner's `--configure-git` flag decides the signing mode. With the flag, commits made from a hook are signed as the session. Without it, `commit.gpgsign` and `tag.gpgsign` are `false`.

Before v2.1.280, the runner set none of the lifecycle-hook git settings, and under `--configure-git` a hook's commit failed unless the hook turned signing off:

```bash
git -c commit.gpgsign=false commit -q -m "runner snapshot: $CLAUDE_RUNNER_SESSION_ID"
```

A hook that keeps this option leaves its commits unsigned even under `--configure-git`.